After upgrading the TypeScript Agent SDK from 0.2.x to 0.3.142, Lena finds that her customer-onboarding tool can no longer import the function that reopened old conversations. That release removed the V2 session API, including `unstable_v2_resumeSession`.

The supported route is the `query()` API, also called V1. A saved session continues when its ID is passed as `resume` inside `options`, next to the new prompt:

```typescript
import { query } from "@anthropic-ai/claude-agent-sdk";

const resumedQuery = query({
  prompt: "What number did I ask you to remember?",
  options: {
    model: "claude-opus-4-7",
    resume: sessionId
  }
});

for await (const msg of resumedQuery) {
  console.log(msg);
}
```

Here `sessionId` is the value Lena saved from `msg.session_id` while iterating an earlier query. The prompt goes into the call itself, so there is no separate `send()` step, and she reads the replies by looping over the returned query.